# Annotated Shell Session: Tidying a Repository with `ant apply`

A developer is cleaning up a project whose Claude API agents and skills are managed by `ant apply` (`ant` CLI 1.30.0 or later). The repository keeps a separate lockfile for each workspace, because the command refuses a lockfile whose organization or workspace doesn't match the credentials in use.

```bash
ant apply --dry-run -v --lock-file staging/claude-lock.json
```

Left alone, `ant apply` would search upward from the current directory for a lockfile. `--lock-file` names the staging one directly. `-v`, short for `--verbose`, adds unchanged resources and full field values to the plan and alters nothing else.

```bash
ant apply --prune --lock-file staging/claude-lock.json
```

An agent file was deleted last week, and its resource stayed in place with a warning. `--prune` removes resources that the lockfile lists but no file declares. They are archived, except for skills, which are deleted.

```bash
ant apply --upgrade --lock-file staging/claude-lock.json
```

One agent references a skill by GitHub URL. Such a skill stays pinned to the commit recorded in the lockfile until `--upgrade` resolves the URL again.

```bash
ant apply --force --lock-file staging/claude-lock.json
```

A teammate edited an agent in the Claude Console, so the plan was refused. `--force` applies even where a resource was changed, archived or deleted outside the files. The developer first confirmed that there were no other outside changes, since the flag would overwrite those as well.

The session used six of the seven flags: `--dry-run`, `--verbose`, `--lock-file <path>`, `--prune`, `--upgrade` and `--force`. The seventh, `--yes`, applies without asking for confirmation and is required when there's no terminal. Here the developer approved each plan at the prompt.